To remove single sign-on (SSO) completely from a Claude organization (Team or Enterprise plan) or a Claude Console organization, follow this order:

1. Switch off any enabled enforcement toggle, **Require SSO for Claude** and **Require SSO for Console**, so that people aren't blocked from signing in while the change takes effect.
2. Click "Manage SSO."
3. Under **Danger zone**, select "Delete connection."
4. Confirm by typing DELETE CONNECTION.

There is no way to reverse this removal once it is confirmed, and everyone with an email address on the verified domains is signed out.